"Cowork felt slow this afternoon" is the whole ticket, and a site reliability engineer at a publisher has received several like it. Timing tasks by hand with a stopwatch hasn't told her whether the wait comes from requests to Claude or from the tools that a task runs.

Cowork's exported OpenTelemetry events let her separate the two. To identify performance bottlenecks, she tracks API request durations alongside tool execution times. The `api_request` event, logged for each API request to Claude, reports its duration in milliseconds in `duration_ms`. Failed requests produce an `api_error` event that also has `duration_ms`, plus an `attempt` number for retried requests. Tool result events support analysis of average tool execution times.

Monitoring is available on Team and Enterprise plans once an admin configures the OTLP endpoint. Sessions that run on a user's computer need Claude desktop app version 1.1.4173 or later.